A spreadsheet that prices every cached prompt read at one tenth of base input will overstate the cost on eight Claude models. Four of them charge half of that, 0.05x base input: Claude Opus 5.6, Claude Opus 5.5, Claude Sonnet 5.6 and Claude Sonnet 5.5. The other four charge a quarter of it, 0.025x: Claude Fable 5.2, Claude Fable 5.1, Claude Mythos 5.2 and Claude Mythos 5.1. The 0.1x figure is correct for all remaining models. Anthropic lists this rate as "cache hits and refreshes," since reading a cached prefix also refreshes it.